**Reading the prompt and the scoring rule side by side**

Take an eval case for a Claude application whose prompt requests at least three examples. A model supplies exactly three and fails, because the scoring function accepts only more than three. In another case the prompt requests an explanation, the model writes one, and only the final number gets checked. Both times the score ignores what was asked, and instruction-following models are penalised. The check that exposes this, asking whether the grader rewards what the prompt asks for, is prompt-grader agreement.